**A Rivet sample was copied exactly and still fails**

Faithfully reproducing a Zoom Rivet sample does not guarantee that it runs in another environment. The module may be set up for the wrong auth type, so it is worth confirming whether Client Credentials, User OAuth or S2S applies. What the sample's README assumes may differ from the current TypeDoc signatures and needs reconciling with them. Environment key names may also need normalizing to the project's own standard. "Rivet Common Issues", in the Zoom plugin's `rivet-sdk` skill, groups these checks as "Sample parity mismatches".